"Do NOT proceed until status=succeeded" and "WAIT for CI/CD deployment" are instructions written to stop a coding agent from moving ahead before its infrastructure had deployed. They were placed in the agent's initial message, while its continuation message was pared down to checking the SSM deploy-state and wiring the frontend variable `VITE_API_URL` if absent. Both messages live in `claude_code.py`, and the edits came with commit `3744400` of riv2025-long-horizon-coding-agent-demo, Anthropic's archived AWS re:Invent 2025 demo.